`thinking={"type": "adaptive"}` can be passed to `client.messages.count_tokens` in the Anthropic Python SDK to count a multi-turn conversation with thinking. The `messages` list holds a user question, an assistant turn and a follow-up. The assistant `content` combines a `thinking` block, with fields `thinking` and `signature`, and a `text` block. This Claude Opus 5.6 example shortens the long strings and prints a result such as `{ "input_tokens": 88 }`.

```python
client = anthropic.Anthropic()

response = client.messages.count_tokens(
    model="claude-opus-5-6",
    thinking={"type": "adaptive"},
    messages=[
        {
            "role": "user",
            "content": "Are there an infinite number of prime numbers such that n mod 4 == 3?",
        },
        {
            "role": "assistant",
            "content": [
                {
                    "type": "thinking",
                    "thinking": "This is a nice number theory question. Let's think about it step by step...",
                    "signature": "EuYBCkQYAiJAgCs1le6/Pol5Z4/JMomVOouGrWdhYNsH3ukzUECbB6iWrSQtsQuRHJID6lWV...",
                },
                {
                    "type": "text",
                    "text": "Yes, there are infinitely many prime numbers p such that p mod 4 = 3...",
                },
            ],
        },
        {"role": "user", "content": "Can you write a formal proof?"},
    ],
)

print(response.json())
```